MyBills AI, a plugin in the Claude marketplace that checks household bills in India, takes the bill amount from the billing company. Its listing states that the amount always comes from the company and is never typed or changed. What the user supplies is the bill type or company, or a photo or PDF of the bill, followed by a choice from a numbered list and the number on the bill.